Claude Enterprise in AWS Marketplace is the full Claude Enterprise product, with SSO (single sign-on), admin controls, and native integrations. Both seats and usage are billed through AWS. Anthropic presents it as the option a company rolls out, one of four paths to Claude on AWS covered in the webinar "Enterprise Transformation with Claude on AWS: Paths to Production".